**Q: Earliest Anthropic Java SDK version with Claude Managed Agents?**

That is version 2.22.0, released on 2026-04-08, which added support for Claude Managed Agents to the Anthropic Java SDK. The same release introduced a Bedrock Mantle client, so 2.22.0 is the starting point for that client too. Individual Managed Agents features arrived in later versions. The Memory public beta came in 2.27.0 (2026-04-23), self-hosted sandboxes in 2.33.0 (2026-05-19), and deployments in 2.40.0 (2026-06-09). Treat 2.22.0 as the floor, and choose a later version if you depend on one of those features.